**Showing "Stopped" too early in a user interface**

An app that labels a Claude Managed Agents (beta) agent as stopped the moment its interrupt request returns can be wrong. The return confirms only that the events entered the queue. The session keeps its `running` status until the agent has actually applied the `user.interrupt`. During that wait, the timestamp recording when the event finished processing has no value: `null`, or `None` for Python clients. That timestamp is `processed_at`, which Java and PHP call `processedAt` and which C# and Go call `ProcessedAt`.